**`CMA_SERVER__API_KEY` on Docker Compose**

The `CMA_SERVER__API_KEY` variable sets the server API key for self-hosted Claude Managed Agents. To replace the key on Docker Compose around an upgrade, stop your clients and your own workers, and set the new value in both the old and the new `.env`. From the running release's Compose directory, save the logs and restart the server:

```bash
docker compose up -d
```

Give the key to your clients, and then start them and your workers again.